Letting Claude decide for itself when a task warrants a dynamic workflow (a background script orchestrating many subagents) removes the need to request one in each Claude Code prompt. There are two durations to choose from. For just the present session, enter `/effort ultracode`, which from v2.1.284 keeps the session's effort level as it is, and enter `/effort ultracode off` when finished. For every new session, configure the `ultracode` setting instead. Either way, the session mode in which Claude plans workflows for substantive tasks automatically is named ultracode.